A developer at a bicycle rental startup is wiring Claude to an internal fleet-status service. In the Claude Console, a badge reading **Needs certificate** sits beside the name of the connection he created, and he assumed encryption was already handled for him.

With MCP tunnels on Claude Platform, a research preview feature for reaching private MCP (tool) servers, the proxy on his side terminates inner TLS. It does so with a server certificate signed by a certificate authority (CA) that he controls, so his CA certificate has to be registered with the tunnel.

In the local Docker Compose quickstart, he generates the CA with OpenSSL, producing `data/ca.crt`. He then opens the tunnel detail page in the Console, clicks **Add certificate**, and uploads that file or pastes its contents. The **Needs certificate** badge goes away afterward.